A purchasing clerk at a job shop spends most of her week near the estimators, who answer customers asking for prices. Today the question runs the other way: she needs outside shops to price a part for her plant, and she wonders whether Claude has anything built for that direction.

It does. The `supplier-quote-request` skill belongs to the Claude for Manufacturing plugin, kept in Anthropic's `claude-plugins-official` repository on GitHub. It handles the RFQ, or request for quote, going outbound. The skill describes itself as "The RFQ pointed the other way: instead of a customer asking us to quote, we are asking suppliers to quote us." She does not need to memorize its name. With the plugin installed, she describes what she needs and the matching skill picks it up, building the package for suppliers and carrying the sourcing event through to her decision.